**A search nested inside code**

An analyst's market-research script, maintained by Farid, lets Claude run code that performs web searches. In the trace, some searches hang under another tool instead of under the request, and Farid wonders whether the tree is broken.

The nesting is how Claude API OpenTelemetry tool spans work on the Messages API. A tool span's parent is normally the `anthropic.messages.create` span for the request in which the API runs the tool. For a tool use from code that another tool runs, the parent is that tool's span; on the Messages API, that tool is the code execution tool.

Children of an API tool span are the steps within the tool use. Examples are a tool span for `web_search` called from code execution, or the MCP client spans for an MCP tool's call. Farid should count searches at every depth.